StockPilot is the sample inventory-management agent used in the workshop "Compose multi-agent systems with Skills and MCP", which was Workshop W5 of Anthropic's Code with Claude 2026 and runs 45 minutes. Its code and instructions are in the `agent-decomposition/` folder of the GitHub repository anthropics/cwc-workshops. Anthropic labels these files as workshop materials that are not maintained and not accepting contributions.